`InternalHyperlink`, in the `docx` JavaScript library, links to another place within the same Word document. Its `anchor` property names the destination, and the target Paragraph carries a `bookmark` with a matching `id` and `name`. The `docx-js.md` tutorial in the resume-generator demo of anthropics/claude-agent-sdk-demos uses `section1` for all three values:

```javascript
new Paragraph({
  children: [new InternalHyperlink({
    children: [new TextRun({ text: "Go to Section", style: "Hyperlink" })],
    anchor: "section1"
  })]
}),
new Paragraph({
  children: [new TextRun("Section Content")],
  bookmark: { id: "section1", name: "section1" }
}),
```